"If storage breaks, how many accounts do we have to call?" asks the product manager of a Claude-based ordering assistant for dental-supply distributors. Most distributors rely on the vendor's storage and encryption key for safety data. One large distributor brought its own.

With Enterprise Frontier Safeguards (EFS) on Claude Platform, the answer depends on whose bucket or key failed. A failure of the vendor's key or bucket affects every customer whose traffic uses them, so the call list covers all the distributors in that group. A failure of a customer's key or bucket usually affects only that customer, so trouble with the large distributor's bucket would normally mean one call. The word "usually" belongs in the estimate, since this isn't a guarantee. The large distributor's traffic runs through a workspace linked to it alone, with its bucket and key attached.